An existing Anthropic commitment can be put toward certain purchases made through the Claude Marketplace, and Netlify Enterprise is one of them. Its listing states the condition plainly: "If you have an existing Anthropic commitment, you can apply it here." The Claude Marketplace is the channel given for buying this deployment platform, and organizations are asked to get in contact to work out which path suits them.